**Coinbase plugin (Claude marketplace)**

The Coinbase plugin is listed in the Claude marketplace on claude.com. Its listing describes it as "Read-only Coinbase MCP access to market data, authorized balances and holdings, and order history." MCP stands for Model Context Protocol. The description names three kinds of information: market data, the balances and holdings that have been authorized, and the history of orders. The access to all three is described as read-only.